Before a shell command executes or a network request goes out, Claude Code can have a classifier look at the action first. The permission mode that works this way is called auto mode. Where the checking happens depends on the setup: in sessions where server-side checks are turned on, the majority of the checking is done by the server as part of the session's own model requests.